A theater's lighting program lets an operator click one fixture, then hold Shift and click another to select the row between them. The developer automating it tried pressing Shift for two seconds on a timer and racing the click in underneath.

Claude's `computer_toolset_20260801` computer use toolset needs no timer for this. The five click members, `left_click_drag` and `scroll` accept an optional `text` parameter naming modifier keys: `shift`, `ctrl`, `alt`, `super` (the Command or Windows key), or a combination joined with `+`, such as `ctrl+shift`.

```json
{
  "type": "tool_use",
  "id": "toolu_01Qg8m3XqC5aRy7tD2eS4jUg",
  "name": "left_click",
  "toolset_name": "computer",
  "input": { "coordinate": [500, 300], "text": "shift" }
}
```

This shift+click can extend a selection. The application holds the modifier only while that click or scroll lasts, then lets go. The `hold_key` member differs: it keeps a key down for a stated `duration`.